**How to get back to a Claude Code conversation**

These steps rely on improvements from Claude Code 2.1.359 (January 5, 2027).

1. **Search by title.** Run `/resume` and type the words you remember. The release made this search match the words of a conversation's title in any order. For a conversation titled "Fix login redirect bug", typing "redirect login" finds it.

2. **Check that you opened the current copy.** A conversation that moved to the background leaves an old copy behind. Since 2.1.359, resuming the old copy tells you that the conversation moved and shows the command that opens the newer one. Run that command to continue from the newer copy.

3. **After a crash, expect a check first.** The release changed what happens on resuming after a crash: before running a background command again, Claude checks whether that command caused the crash.

4. **Clean up sessions without losing track of what goes.** In `claude agents`, pressing ctrl+x on a section is a two-press action. The release made the first press say which sessions would lose uncommitted changes or git-ignored files. Deal with anything you want to keep from those sessions, then press ctrl+x again to remove them.

5. **Read the removal confirmation.** When you remove a session in `claude agents`, the confirmation began saying, in the same release, when its conversation is kept.

If none of these messages appear where you expect them, confirm the installed version:

```
claude --version
```